`name:`, `model:`, `system:` and `tools:` are the named arguments that `$client->beta->agents->create()` uses to define a Claude Managed Agents agent in PHP (SDK 1.0.0+). `system:` is the system prompt, and `tools:` is an array that can hold an agent toolset entry. The result is reusable and versioned, so store its ID and keep this call out of the request path.

```php
$agent = $client->beta->agents->create(
    name: 'Coding Assistant',
    model: 'claude-opus-5-6',
    system: 'You are a helpful coding assistant.',
    tools: [
        BetaManagedAgentsAgentToolset20260401Params::with(
            defaultConfig: BetaManagedAgentsAgentToolsetDefaultConfigParams::with(
                permissionPolicy: BetaManagedAgentsAutoPolicy::with(),
            ),
            configs: [
                BetaManagedAgentsWebFetchToolConfigParams::with(enabled: false),
                BetaManagedAgentsWebSearchToolConfigParams::with(enabled: false),
            ],
        ),
    ],
);
```